**Turning Claude users into your application's users**

Someone who finds your MCP connector in Claude may have no account with your application yet, or may have one that isn't tied to Claude. Both people can be handled at the moment they add the connector: the first signs up with their Claude account, the second links an existing account to it, and either can return later by signing in with Claude again. A developer enables this by adding Claude as a sign-in option for the connector, which is in beta and requires a remote connector with a Verified directory listing.